**Checklist for a forbidden flagged message read on Claude Platform**

Four questions help resolve a 403 returned when you read a flagged message through the Safety Cases API on Claude Platform:

1. If your organization has an IP allowlist, is the sending address on it?
2. Do `ANTHROPIC_API_KEY` or `ANTHROPIC_AUTH_TOKEN` hold other credentials? Unset them if so.
3. Does the user or service account behind the token have the admin role?
4. Is the credential an access token for flagged messages that carries the `flagged_messages:read` scope?